Claude Duet, in which Claude works as a proactive agent, lives in its own app, separate from the main Claude app. Anthropic built it for professionals and small business owners. In the article introducing Claude Duet, Anthropic said that what it learns from users will shape how Claude Duet and the main Claude app work together.